**What actually inspects our requests once EFS is enabled, and can we extend it?**

*First week on this project. I pictured some pipeline where we register extra detection rules.*

Anthropic's automated safety monitoring does the checking under Enterprise Frontier Safeguards (EFS), which is in beta. These are automated systems that look for patterns of misuse across many requests, and no person sees your content during that step. You can't extend them: adding your own classifiers isn't supported. Your organization's role comes afterward. With EFS, the monitoring analyzes data stored in your cloud account, and your team reviews any findings it produces.